**If a member shared their plugin with lots of people, will a plain `for` loop in the Python SDK stop after the first batch?**

It keeps going. With the Anthropic Python SDK, iterating over the result of `shares.list` automatically fetches more pages as needed:

```python
client = anthropic.Anthropic()

shares = client.organization.plugins.shares.list("plugin_01Mr2wP7sU3aJ8vX5cY6nS9t")

for share in shares:
    print(f"plugin_id: {share.plugin_id}")
```

Pass the ID of a member-owned plugin as the positional argument. The method uses the Plugins API, which is available to Claude Enterprise organizations only, and it needs an Enterprise Admin API key with the `read:plugins` scope. An organization-owned plugin has no shares, so passing its ID returns `404`.